**MCP File Uploads Working Group: lead, meetings and channel**

The Model Context Protocol (MCP) File Uploads Working Group is led by Den Delimarsky of Anthropic, whose GitHub handle is @localden. The group meets in a working session held biweekly for 30 minutes, and the purpose of that meeting is technical discussion and proposal review. Its channel on Discord is `#file-uploads-wg`.